**Architecture review form: scanned-manual assistant on Amazon Bedrock**

*Which model does the service use, and under what identifier?*
It uses Claude Opus 4.7. Bedrock identifiers carry a prefix that the Claude API form lacks. On Amazon Bedrock the ID is `anthropic.claude-opus-4-7`. A second component goes through Amazon Bedrock (bedrock-runtime), where the ID is `global.anthropic.claude-opus-4-7`. The configuration stores the two values separately.

*What goes in and what comes out?*
Technicians send photos of equipment together with text from repair manuals. Claude Opus 4.7 takes text and images as input and produces text as output, so answers are written instructions and never generated pictures.

*How much manual text fits in one request?*
The context window is 1M tokens, which corresponds to roughly 555k words or 2.5M Unicode characters on the current tokenizer. Claude Opus 4.7 introduced that tokenizer. Our first sizing used about 750k words per million tokens, a figure that holds for models before Claude Opus 4.7. By the corrected ratio, the 600k-word manual set is too large for a single request and will be divided.

*How recent is the model's own knowledge?*
Its reliable knowledge cutoff, the date through which its knowledge is most extensive and reliable, is January 2026. The training data cutoff is also January 2026. Manuals for equipment launched after that month will be supplied in the prompt.

*What is the lifecycle position?*
Claude Opus 4.7 was released on April 16, 2026, and has the status "Active (legacy)". Retirement will come no sooner than April 16, 2027, one year after release. The team records that date as a lower bound and will revisit the model choice ahead of it.